# Troubleshooting: Remove a Telemetry Destination Workspace (Claude API, beta)

This entry covers the beta Claude API call `DELETE /v1/organizations/telemetry_destinations/{destination_id}/workspaces/{workspace_id}`, which removes one workspace from the workspace list of a telemetry destination.

**The request returns 404.**
The API responds with 404 when the workspace isn't on that destination's list. Check that the `wrkspc_...` ID in the path is the one you intended and that it is actually listed on this destination.

**The request returns 400.**
Look at the destination's `workspaces.type`. A destination of type `all` doesn't keep a workspace list, so a removal request has nothing to act on and the API returns 400. Removal applies to destinations that have an `include` or `exclude` list.

**Spans from the workspace began arriving after the removal.**
This is the expected result on an `exclude` list. Removing a workspace from such a list makes its spans start going to the destination. The call stops spans only when the destination's list is of the `include` kind.

**The workspace is archived and still appears on the list.**
Archiving doesn't block the call. An archived workspace can be removed from a destination's list with the same DELETE request as any other workspace.

**It is unclear whether the call succeeded.**
Success is a 200 response whose `type` is `telemetry_destination_workspace_deleted`. A 404 points to a workspace that wasn't listed, and a 400 on an `all` destination points to a list that doesn't exist.